Amara administers Claude Code for a mapping startup and wants only approved tool servers connected, whether an engineer, a project or a plugin adds them. She set a single key, `allowManagedMcpServersOnly`, in managed settings (the admin-owned policy), and unapproved MCP servers kept loading.

That key restricts nothing on its own. It makes the managed list the only allowlist that applies, and the list itself lives in `allowedMcpServers`. If managed settings don't also set `allowedMcpServers`, every server that passes the denylist loads. Amara needs the pair:

```json
{
  "allowManagedMcpServersOnly": true,
  "allowedMcpServers": [
    { "serverUrl": "https://deploy.example.com/*" }
  ]
}
```

Together the two keys give her platform team an allowlist for the MCP servers that engineers, projects and plugins add. Servers built into Claude Code, such as Claude in Chrome, skip the allowlist, so blocking one takes a `deniedMcpServers` entry.